Course listings at a university are spread across the main site, `example.com`, and department sites such as `physics.example.com`. The developer of a degree-planning agent first permitted the main address and lost the departments. She then swapped in a starred pattern and lost the main site.

Both outcomes follow from how Claude Managed Agents matches `allowed_hosts`, the host list of an environment with `limited` (deny-by-default) networking. A bare hostname matches that exact host only, so `example.com` does not match even `www.example.com`. The wildcard `*.example.com` matches every subdomain but not `example.com` itself. Covering the domain and its subdomains takes both entries:

```json
{
  "networking": {
    "type": "limited",
    "allowed_hosts": ["example.com", "*.example.com"]
  }
}
```

Under `limited` networking this list applies to the sandbox and to the `web_search` and `web_fetch` tools, so both gain the main site and all the department sites.